Four or more fallback models in one Claude API request are too many for the server-side fallback beta: three is the ceiling, and exceeding it returns the 400 error "fallbacks: List should have at most 3 items after validation, not {count}". Repeats are rejected as well. When two entries resolve to one model, delete either of them to clear the 400 error "`fallbacks[{index}].model` '{entry}' duplicates an earlier entry in the fallback chain." Both checks apply to the `fallbacks` list.